The `files[]` parameter of Create Plugin (`POST /v1/organizations/plugins`, in the Claude Plugins API for Claude Enterprise organizations) holds the files of the Plugin's first version, in one of two forms. In the first, each file is its own part, and the part's filename is the file's path within the Plugin, for example `skills/review-pr/SKILL.md`. In the second, a single `.zip` or `.plugin` archive holds them all. Both forms must include the manifest:

```
.claude-plugin/plugin.json
```